**Q: One of my custom tools shows no permission policy when I read it with the Anthropic Terraform provider's `anthropic_beta_agents` data source. My guess is that it's treated as always allowed. Am I reading that correctly?**

You are. The attribute `items.tools.custom.permission_policy` holds the permission policy for a custom tool, and it can be absent when none was set. An absent policy means `always_allow`, one of the three nested attributes that the policy has, alongside `always_ask` and `auto`.

In practice, a check for custom tools that run under `always_allow` has to count tools whose `permission_policy` is missing as well, because the missing value carries that meaning. The attribute is read-only in this data source, like the custom tool's `name`, `description` and `input_schema`.